**I deduplicated my Claude API eval with an exact string match, so the dataset script is done, right?**

Exact matching covers only part of one check. A short script that loads the entire case set should report the duplicate rate for both exact duplicates and near duplicates, so cases that differ only slightly get counted as well. The same script should report the balance of labels or categories, which shows whether the set is skewed toward one kind of case. It should also report two length distributions, one for the prompts and one for the expected answers. Run it over every case rather than a sample, because these checks are cheap and work regardless of how large the set is.